**Q: Some tool calls in my Claude Managed Agents session seem to want approval. How do I spot those, and what do I send back?**

Check the `evaluated_permission` field on each tool-use event that comes through the session's event stream. When its value is `ask`, the call is paused for confirmation, and your client must answer it by sending a `user.tool_confirmation` event.

Two details matter. First, every such event needs an answer, so apply the check to all tool-use events and not only to the tools you expect to be gated. Second, timing: respond when the tool-use event arrives. An unanswered call waits indefinitely, and without async tools it blocks new messages in the session.